The environment variables `ANTHROPIC_API_KEY` (a key) and `ANTHROPIC_AUTH_TOKEN` (a token) are where the Anthropic SDK and the `ant` CLI look for credentials. With both set, the key is the one sent. That matters for the IP allowlist Admin API (beta), because a Claude Console organization replaces its list with an access token. The key variable has to be cleared for the token to be used:

```bash
unset ANTHROPIC_API_KEY
```